**Where a plaintiff's negligence is a complete bar**

Alabama, Maryland, North Carolina, Virginia and D.C. are the pure contributory negligence jurisdictions, in which the defense bars the claim completely, according to the element templates in Anthropic's claude-for-legal repository. The other two regimes named are pure comparative fault and modified comparative fault with a 50% or 51% bar. Since the effect turns on the regime, the baseline is jurisdiction-dependent: negligent conduct by the plaintiff, proximate causation of the plaintiff's own injury, and apportionment of fault for comparative regimes. This is the claim-chart skill's comparative fault / contributory negligence template.